**One key, two APIs outside the Compliance API**

Browsing the Compliance API for plugin or connector resources turns up nothing, because Claude Enterprise exposes them elsewhere. The same Compliance Access Key still works for reading them if two conditions hold: it carries `read:compliance_org_data`, and the Compliance API is switched on. Point it at the Admin API, using the Plugins API for plugins and marketplaces and the Connectors API for connectors and members' requests. That second API is a beta, closed to organizations with HIPAA readiness enabled, and each call must send `anthropic-beta: ce-connectors-2026-09-16`.